After a suspicious login alert, a consulting firm's incident tool logs an analyst out of Claude. Two surprises follow. The analyst complains that her session on an individual plan ended too, and minutes later she is working in the firm's Claude Enterprise (claude.ai) organization again.

Both outcomes match how the Claude Enterprise Admin API behaves. The beta endpoint `POST /v1/organizations/users/{user_id}/sign_out` acts on the person's whole Claude account. Sessions in other organizations end, and so do sessions on an individual plan, which is worth stating in the notice the tool sends to the employee.

Signing out is not a lockout. The member keeps their seat and role and can sign in again right away. If the firm needs the analyst kept out, it has to remove her or, where single sign-on is required, disable her identity provider account.